The response body of `POST /v1/organizations/spend_limits` has eight fields: `type`, `id`, `created_at`, `updated_at`, `scope`, `amount`, `currency`, and `period`. This Spend Limits API endpoint, available only to Claude Enterprise organizations, sets a spend limit override for one member, and the object it sends back has `type: "spend_limit"`. The `amount` is in minor currency units, so the sample below shows a monthly limit of $750.00.

```json
{
  "type": "spend_limit",
  "id": "spl_01RsTuVwXyZaBcDeFgHiJk",
  "created_at": "2026-05-11T10:02:44Z",
  "updated_at": "2026-05-11T10:02:44Z",
  "scope": { "type": "user", "user_id": "user_01AbCdEfGh" },
  "amount": "75000",
  "currency": "USD",
  "period": "monthly"
}
```